`app_mentions:read` is a Slack scope added under OAuth & Permissions → Bot Token Scopes. It grants an app permission to see mentions, but it does not cause Slack to deliver them. Anthropic's Slack × Claude Managed Agents quickstart warns that a second page is also required: go to Event Subscriptions, toggle it On, set the Request URL, and add `app_mention` under "Subscribe to bot events." Skipping that second page results in zero deliveries with no error anywhere.